**tres-erp-rule-suggestions**

`tres-erp-rule-suggestions` is a skill in the TRES Finance Plugin for Claude Code. It guides users through creating ERP (enterprise resource planning) accounting rules for crypto organizations on the TRES Finance platform. According to the plugin's marketplace listing, the skill uses a layered rule engine to map every transaction type to the correct chart of accounts entries.